The session should hear back about a custom tool call even when the tool breaks. For that reason the TypeScript reference custom tool loop for Claude Managed Agents (beta) tries to send a result on both paths, success and failure:

```typescript
await send(
  {
    type: "user.custom_tool_result",
    custom_tool_use_id: call.id,
    content: [{ type: "text", text: text || "(no output)" }],
    is_error: isError
  },
  signal
);
```

If `callTool`, the function executing the tool, threw, `isError` is true and `text` is `Tool failed: ${error}`. `send` is the loop's retrying helper, and the step holding this logic is `run`.